**Q: We moved our Claude API script over to `import` syntax, and the line that locates a prompt file beside the script now crashes, complaining that `__dirname` doesn't exist. Would `__filename` work instead?**

It would fail the same way. The crash, `ReferenceError: __dirname is not defined`, tells you that the TypeScript file is running as an ES module, where both `__dirname` and `__filename` are undefined. Never write `path.join(__dirname, ...)` in an ESM `.ts` file. For a path relative to the script, derive the directory from `import.meta.url` and join onto that:

```typescript
const here = path.dirname(fileURLToPath(import.meta.url));
const prompt = fs.readFileSync(path.join(here, "prompt.txt")).toString();
```

The variable `here` now does the job that `__dirname` used to do.